**What should be on my pre-migration checklist about data retention when a production workload moves from Bedrock to Claude Platform on AWS?**

If the workload depends on data-retention guarantees, confirm two things before you move it: that Zero Data Retention (ZDR) is enabled for your organization, and that it applies to the models you use.

ZDR is opt-in on Claude Platform on AWS. It follows the first-party Claude API policy, which means it's available on request, and you ask for it through your Anthropic account representative.

The second check matters because a ZDR arrangement might not reach every model. Covered Models, a group that includes Claude Opus 5.6, require 30-day data retention unless your organization qualifies to use them under ZDR. Your account representative can tell you whether it does.